Every new hire at a small accounting practice gets the same onboarding email: download this zip file, then add it to your own Claude account by hand. Half of them forget, and the office manager spends her Mondays chasing people.

On a Claude Team or Enterprise plan, that email can be retired. When an organization owner uploads a skill (a packaged workflow for Claude) through organization settings, at Organization settings > Plugins & skills, it becomes available to everyone in the organization. Individual users no longer need to upload the same skill themselves.

Staff who want to find it open Customize > Skills in Claude, where skills uploaded through organization settings are listed for them. The office manager only needs an owner to do the upload once.